**`kubectl rollout status` for the self-hosted Agent Proxy**

`kubectl rollout status` waits for a rollout of Claude Code's self-hosted Agent Proxy to finish after its Kubernetes Deployment changes. Run it from a shell with access to the cluster:

```bash
kubectl --context '<context>' -n agent-proxy rollout status deployment/agent-proxy
```

Replace `<context>` with your cluster context. The command uses `agent-proxy` for both the namespace and the Deployment name, so change those if yours are named differently.